At a real-estate listing startup, a developer opens a Claude API savings table, sees a cheaper model in the top row and starts that switch first. The table was sorted by size of potential saving, and he read it as a to-do list.

Reports from the `/claude-api cost-optimize` workflow guard against this with a fixed caption on the shortlist of levers (cost-reducing techniques): "ranked by savings ceiling, not application order". The label exists so that the ranking can't be mistaken for the sequence in which the diffs are applied.

The two orders can differ. Free wins such as prompt caching lower cost without lowering quality and go first, while tradeoffs such as model choice change what the model can do and go last. The developer should take his sequence from the numbered proposed changes in the report.